**Worked example: charging Claude spend back by cost code**

Consider a company on Claude Enterprise that charges its Claude spend back to cost centers. Its IT team already tracks a code for each cost center and wants Claude's usage and cost reports to be organized by those same codes. This is the situation that the Admin API for project tags addresses, along with the parallel case of an organization that charges spend to client-matter numbers. The API is in beta for eligible Claude Enterprise organizations, so the example assumes that the company is eligible.

The work begins with an organization owner, who opens claude.ai and creates a tag key. A tag key is a reporting category, and this company's category is cost code.

From there the company's own systems take over through the Admin API. They can list tag keys, which shows the cost code key that the owner created. They can add values to that key, for instance `CC-4410`, the code that Anthropic used when illustrating the feature with a `cost_code` tag. They can also set tags on a project, so a claude.ai project whose spend belongs to `CC-4410` receives that tag.

No admin has to tag the projects by hand, because the company's systems apply the tags. The Claude Enterprise usage and cost reports then group by those tags, which means that they group by the cost codes the company was already tracking.